**When HIPAA readiness takes a separate organization**

Setting up another organization in a different Google Cloud project, and making sure it too has active negotiated pricing with Anthropic, is sometimes necessary before HIPAA readiness can be enabled in the Claude Console on Claude Models on Google Cloud (Anthropic managed). The case that calls for it is an existing organization with a zero data retention (ZDR) arrangement, which doesn't meet the requirements for Console enablement.